**The most-specific-first exception chain (Claude API SDKs)**

A most-specific-first chain is a series of `catch`, `except` or `rescue` clauses ordered from the narrowest exception subclass to the base class. In Claude API code, each category that is handled differently gets its own clause. The main split is between retryable failures (429, statuses of 500 and above, network errors) and non-retryable 4xx responses. One broad catch-all discards the per-status information that the SDK's classes carry. Every Claude API SDK uses this chain shape except Go and Rust.